Applying to the Anthropic verification program that matches your use case is how you request access to a restricted Claude model. Anthropic runs more than one such program, among them the Cyber Verification Program, so the right application depends on what the organization plans to do. The model behind this gate is Claude Mythos 5.1, released on September 1, 2026, and an organization without verification cannot use it.